**Incident review (hypothetical): a re-listing connector and a wave of 400s**

*What happened.* An agent built on the Claude API with Claude Mythos 5.2 used a connector that re-listed its tools mid-session. Claude Mythos 5.2 has preserved thinking, so each `thinking` block's `signature` covers the set of `tools` along with `system` and the earlier messages. The team had already measured the re-listing as a cause of prefix mismatches and had not fixed it. They still deployed `prefix_mismatch_behavior` as `"error"`, and sessions that hit a re-list started failing with 400s.

*Mistake.* `"error"` is never the production setting while a measured cause remains unfixed.

*Why no quick patch existed.* Most history edits can be rewritten so that requests only append. A few shapes have no natural append-only form: a connector that re-lists or a same-name tool definition change without the `inline-tools-2026-09-15` beta, and keep-tail or background compaction without the `compact-2026-09-04` beta. A rename-and-withdraw form exists for tools but is rarely worth adopting. This product was not using the `inline-tools-2026-09-15` beta.

*Resolution.* For such a cause, the remedy is a decision. The team measured what the re-list cost, picked `"drop_block"` from the two options, set it explicitly, and began logging `input_transformations`. Logging is part of either choice; a team on `"error"` logs the 400s. The cause was recorded as *measured and decided*, with the setting and its cost.

*Follow-up.* The strict setting moved to CI, where it belongs. One multi-turn capture for each traffic class now replays with `"error"`, and a commit that introduces a new edit to the conversation prefix fails the build.